To take part in the Model Context Protocol through a group, a person begins by looking at the community channels and at the MCP documentation page titled Working and Interest Groups. Those are the places to go when the goal is membership. A developer curious about agent identity or SDK developer experience, for example, would start there. The groups in question are called Working Groups and Interest Groups, abbreviated WG and IG, and the MCP roadmap lists joining one among the ways to participate.